**Q: We can't give our MCP tunnel deployment a setup token. I assumed that rules out the tunnel entirely?**

It doesn't. Claude Enterprise MCP tunnels have a certificate option for this case, called "your own CA." It applies when the deployment can't have a setup token, and also when it can't access `api.anthropic.com`. You create the certificate authority (CA) for the server certificate that the stack's proxy, `mcp-proxy`, needs.

Know the trade-off before picking it: the CA's key is in the deployment. If that key must stay out, use your own server certificate instead, which comes earlier in the order of options to consider. With either of these, the Owner skips creating a setup token.